A warehouse operations lead, Tomasz, has been pasting screenshots of a shift-planning tool he made with Claude into group chats, and they go stale each time he edits it. Sharing the Claude artifact itself lets his coworkers open the real thing.

The steps are:

1. Open the artifact and click "Share."
2. On Team and Enterprise plans, add people from your organization and choose each one's access level (Viewer, Commenter, or Editor). Enterprise plans can also add groups.
3. Under "Who has access," choose who else can open the artifact.
4. Copy the link and send it.

Tomasz's company is on an Enterprise plan, so he can add a whole group of supervisors instead of naming each one. He does this in Claude on the web or Claude Desktop, since the iOS and Android apps can't change sharing settings.